Priya joined a product team last week. Claude already posts in the team's channel through Claude Tag, and she wants to know which tools it can read, what it has been taught, and what work it starts by itself. So far she has been scrolling old threads and guessing.

The place to look is the channel's Configure page. To reach it, she finds any reply from Claude and clicks the Configure link underneath. Claude Tag's connections, memory, channel instructions, untagged replies and routines are visible there and can be managed from there, although what Priya can change depends on how her organization has set it up. She needs to be a full member of the channel and signed in to her organization's Claude account.

Every channel has its own Configure page, so to check the design channel too, Priya opens the link under a Claude reply in that channel.